**Why does the `/claude-api hillclimb` runner bother refusing to start? A halted round feels like pure friction to me.**

The halt replaces a worse outcome, a silently different eval. Suppose the grader for your Claude app gets edited between rounds and nobody reviews the edit. Without a gate, the next score would come from a changed eval with no sign that anything moved. With the gate, the runner sees that a file listed in `_state.json.harness_paths` has changed since your last run with `--approve-harness`, and the edit surfaces as a stopped round.

Coverage depends on the list. The gate digests only the files named there, so an edit to an unlisted file goes unnoticed. Put the runner script, the grader and every other file that the eval command executes into `harness_paths`, as repo-relative paths.